After a weekly planning call, a catering manager keeps finding that nobody remembers who agreed to phone the fish supplier or by when. He also runs a small food podcast on the side and dislikes writing its episode summaries. The Scriptivox plugin for Claude helps with both. Once Scriptivox has transcribed a recording, Claude can read the transcript and write from it. For the planning call, Claude can produce minutes with owners and due dates, so each task has a named person and a deadline. For the podcast, it can write show notes with chapters. Captions are the third kind of output, should he post a video. The order matters: Scriptivox produces the transcript first, and Claude then works from that text.